**Worked example: sharing one Claude API input token limit among workspaces**

Suppose an organization's Claude API limit for a model is 2,000,000 input tokens per minute. One of its workspaces runs heavy jobs, and the team wants to protect the other workspaces from that load. The Claude API lets an organization set spend and rate limits per workspace for this purpose, so the team caps the heavy workspace at 1,500,000 input tokens per minute.

How much is left for everyone else? Subtract the heavy workspace's actual use from the organization's limit.

- At its ceiling of 1,500,000, the other workspaces have 2,000,000 − 1,500,000 = 500,000.
- At 1,000,000, they have 1,000,000.
- When it is idle, they have all 2,000,000.

The 1,500,000 figure is therefore a cap on that workspace and not a reservation. Capacity that it leaves unused stays open to the others. The arithmetic also has a fixed upper bound, because workspace limits cannot lift the organization's limits.

The team can automate the setup with the Rate Limits API, which reads current organization and workspace rate limits and sets workspace rate limits programmatically.

Once the heavy workspace exceeds its per-minute token limit, its responses reflect that. The headers `anthropic-ratelimit-tokens-limit`, `anthropic-ratelimit-tokens-remaining` and `anthropic-ratelimit-tokens-reset` show whichever limit in effect is the most restrictive, so here they carry the workspace's values.

This example can't be reproduced on Claude Platform on AWS, where per-workspace rate limit configuration is unavailable. Spend limits for the default workspace are also unavailable there and on Claude Models on Google Cloud (Anthropic managed).